**Two reasons text goes missing on Claude Opus 5.6, compared**

Missing content on the Claude API can come from the model's writing style or from a token limit. The remedies differ.

*The model chose to be brief.* Claude Opus 5.6 is a more concise writer than Claude Opus 5.5, and on rare occasions too terse for detailed work like legal review. The remedy is a system prompt addition:

```text
Do not set yourself a word, page or item target. Keep each point tight, but never shorten the work by leaving points out: the reader uses it as the full record and will not re-read the sources, so anything omitted is lost to them. Keep any summary short and let the body run as long as the material needs.
```

Responses get longer and costlier with it, so add it only where more detail is needed.

*The model ran out of room.* With compaction, a beta feature that has the model summarize the conversation, Claude Opus 5.6 wrote longer summaries than Claude Opus 5.5 in Anthropic's testing. A `max_tokens` of 4,096 frequently produced no summary for a long conversation. The remedy is a higher limit: at least 16,000, or at least 64,000 plus streaming when effort is `xhigh` or `max`. This request fragment shows the second case:

```json
{
  "max_tokens": 64000,
  "output_config": {"effort": "xhigh"}
}
```

Java and PHP name the field `maxTokens`; C# and Go name it `MaxTokens`. When compacting on demand, raise it on the request that asks for the summary and handle a missing summary in code. When compacting at a token threshold, raise it on each request that turns compaction on, since too small a value can truncate or lose the summary silently.